**My understanding is that L'Oréal uses Claude for coding as well as for assistants. Have I got that right?**

Yes. The Claude Platform case study on L'Oréal names two primary ways in which the company uses Claude. The first is inside AI assistants that require high-quality reasoning capabilities. The second is across L'Oréal's software development lifecycle, where Claude is reached through tools like GitHub Copilot and Claude Code. The case study also describes the company's conversational analytics system, in which Claude orchestrates specialized agents that turn employees' natural language questions into insights and visualizations.